**Q: So I ask the Flint plugin for a change to my site. What actually happens next, and how do I get to see the result?**

The Flint plugin, which builds and manages websites with Flint's AI website builder, hands the work to background agents. Those agents make the changes to your Flint-managed sites while the plugin monitors their progress. When the edits are complete, the plugin returns preview links so that you can look at what was done.

The sequence has three parts: background agents edit the site, the plugin tracks them as they work, and preview links come back at completion. Deploying to production is something you do when you are ready, according to the Flint listing in the Claude plugin marketplace.